**Design note: blocking input beside an async MCP connection**

The example command-line client in the Model Context Protocol (MCP) docs (2026-07-28 version), written with the Python MCP SDK 2.4.0 or higher, holds a server connection on an `asyncio` event loop and also reads the keyboard. Python's `input()` blocks until a line arrives, so the chat loop moves it to a worker thread:

```python
while True:
    try:
        query = (await asyncio.to_thread(input, "\nQuery: ")).strip()
    except EOFError:
        break

    if query.lower() == "quit":
        break
    if not query:
        continue
    if query.lower() == "clear":
        self.messages.clear()
        print("\nConversation cleared.")
        continue
```

While the user types, the event loop remains free to service the MCP connection. The lines after the read handle input that is not a question for Claude. Both `quit` and end of input (`EOFError`) break out of the loop, an empty line prompts again, and `clear` wipes the stored conversation in `self.messages`.

The worker thread has a side effect on interruption. On Ctrl-C, Python would wait for the thread stuck in `input()`. The entry point avoids that wait by restoring the default handling of `SIGINT` first, so Ctrl-C stops the program at once:

```python
if __name__ == "__main__":
    signal.signal(signal.SIGINT, signal.SIG_DFL)
    asyncio.run(main())
```

Orderly shutdown is handled separately. The connection lives in an `AsyncExitStack`, and one method closes it:

```python
async def cleanup(self):
    """Clean up resources"""
    await self.exit_stack.aclose()
```

`main()` awaits `cleanup()` inside a `finally` block, so it runs after the loop ends normally and also after an error.